Schedule a quiet period and have an Owner on hand before moving a Claude Enterprise organization off the chat-only or the Claude Code and Cowork (local mode) HIPAA configuration, because settings shut off on confirmation, the change is irreversible, and nothing restores previous settings automatically. Only the Primary Owner, whose email address must be verified, can do it. That person opens Organization settings > Data and privacy, chooses Apply unified HIPAA configuration, reviews the listed changes and the documents, then selects it again, which accepts Anthropic's updated Business Associate Agreement (BAA).